**Troubleshooting: `The block is bound to a different conversation`**

*Symptom.* A Claude API request in a multi-turn conversation fails with the message `The block is bound to a different conversation`.

*Feature involved.* This error belongs to preserved thinking, which determines whether a model such as Claude Opus 5.5 or Claude Sonnet 5.6 can use a thinking block you return from an earlier turn. On models with preserved thinking, a block is tied to what preceded it. A test called the prefix check fails the block when `system`, `tools` or any earlier message has changed, and the request can then get a 400 error.

*What to inspect.* Compare the failing request with the one before it. Look for a regenerated system prompt, an edited tool list, or an old message that your code rewrote. Also confirm that assistant turns are sent back exactly as the API returned them.

*Fix.* Make the history append-only. New turns go on the end, and what was already sent stays as it was.

*Choosing how failures behave.* `prefix_mismatch_behavior` selects between two outcomes for a request that fails the prefix check: a 400 error, or the API dropping the failing thinking blocks. Dropping is not free of consequences, since dropping thinking has a cost.

*Seeing what happened.* Read `input_transformations` in the response. It lists the thinking blocks that the API dropped or let through.

*What to rule out.* A block that a newly selected model can't read is never a cause of errors. After a model switch, the API drops such a block for that request, leaves it unbilled, and Claude answers without that reasoning.